Feedback on which rubric criteria an artifact still misses does not come from the working agent's own context in Claude Managed Agents (beta). Once a session has an outcome (a stated definition of done plus a rubric), every iteration goes to a different evaluator with an independent context window. That evaluator scores the work and reports per-criterion gaps for the agent to address in its revision. Its name is the grader.